**Seeing progress on a long-running MCP operation**

A client waiting on slow work wants to know whether it is still running, paused for input, finished, broken or stopped. The Model Context Protocol (MCP) Tasks extension reports these five situations as `working`, `input_required`, `completed`, `failed` and `cancelled`. A server may add a status message for more detail, though messages are not required. This progress visibility comes from the status metadata that MCP Tasks attaches to each task.